**Who made the feature-dev plugin for Claude Code, and what version is it?**

Sid Bidasaria is credited as the author of the Feature Development Plugin (feature-dev), and its README lists the version as 1.0.1. The plugin lives in the GitHub repository `anthropics/claude-plugins-official`, with its README at `plugins/feature-dev/README.md`. The repository describes its `/plugins` folder as holding internal plugins developed and maintained by Anthropic. The plugin itself supplies the `/feature-dev` command, which launches a guided 7-phase workflow for building features, supported by agents for codebase exploration, architecture design, and quality review.